`end_turn` is the `stop_reason` that Claude Managed Agents reports when a turn completes by itself, and it is also the value reported when `user.interrupt` ends a turn early. No separate stop reason exists for interruptions. A drain loop, meaning client code that reads session events until the turn ends, cannot separate the two outcomes by looking at `stop_reason`. When the difference matters, the client remembers that it sent the interrupt, for instance with a flag, and checks that record when `end_turn` arrives.